**`requires_action` while a workflow run is running**

`requires_action` is the sole stop reason that a `session.status_idle` can carry while a dynamic workflow run is running in Claude Managed Agents (beta). It is sent under two joint conditions: no thread (an agent's isolated event stream within the session) is working, and one thread is waiting on the client. Apart from that case, a running run holds the session in the `running` status and no idle is emitted.